**Q: Granted only searches federal grants, right? I also need state and foundation money.**

No, its stated coverage is wider than federal programs. The Claude marketplace listing for the Granted plugin says that users can search "virtually every grant opportunity in existence," and it names three categories: federal, state and private foundation. State and foundation funding are therefore both within the scope that Granted claims. The listing also says that the search works in natural language, meaning that a user describes what they are looking for in ordinary words. The word "virtually" is part of the claim, and the claim itself is the listing's description of the plugin.